To judge whether a turn in a Claude Managed Agents session has finished, for example after a reconnect, find the most recent `session.status_idle` event and inspect why the session stopped. A client that looks only at the session status can quit too early, because a session can be `idle` with its turn unfinished. The field to read on that event is `stop_reason`.